After a book club's online meeting, Lucía finds that the recording bot left her a file called `output.pcm`. The members asked for an MP3, and she needs one command to produce it.

The bot was built with the Zoom Video SDK for Linux, a C++ library whose raw audio capture provides 16-bit PCM through `AudioRawData::GetBuffer()`. The Video SDK Linux guide in the Zoom plugin (partner-built/zoom-plugin in the GitHub repository anthropics/knowledge-work-plugins) gives an `ffmpeg` command for converting captured PCM to MP3:

```bash
ffmpeg -f s16le -ar 32000 -i output.pcm output.mp3
```

The command takes `output.pcm` as its input, with the options `-f s16le` and `-ar 32000` placed before it, and writes `output.mp3`. Lucía's file already has the name that the guide's example uses, so the file names need no change.